A hand-written helper in a hiking-trail app's Go code reads a secret from a text file and passes it along at startup. Every new contributor asks where that file should go.

The Anthropic Go SDK makes the helper unnecessary for the app's Claude Managed Agents code. A client built with no arguments resolves credentials from the environment: `ANTHROPIC_API_KEY`, or `ANTHROPIC_AUTH_TOKEN`, or a profile created by `ant auth login`.

```go
client := anthropic.NewClient()
```

This is the preferred form for local development, and no key is hardcoded. A contributor sets one of the two variables or logs in with the CLI, and the code stays identical on every machine.

The explicit form exists for one situation, when a specific key must be injected. It uses the `github.com/anthropics/anthropic-sdk-go/v2/option` package:

```go
client := anthropic.NewClient(
    option.WithAPIKey("your-api-key"),
)
```